**Q: I've got a report sitting on my laptop and I'd love to just tell Claude "put this in OneDrive." Is that a thing? Any size cap?**

It is, with the local Microsoft 365 connector in Claude Desktop 19.9903.0 or later, for files of up to 7 MB. Claude gives the file's path to `sharepoint_upload_file` or `sharepoint_update_file`, and Claude Desktop sends the content to SharePoint or OneDrive. Claude can name a file in the session's folders, and in a task also a file you attached.

This route isn't available in a HIPAA-ready organization on the Enterprise Admin Console, or in Code sessions on an SSH host. A Code session in WSL needs Claude Desktop 20.24353.0 or later.